**Keeping commits and pull requests tidy**

Amara handles releases for a small software company. Pull requests that bundle unrelated fixes under vague commit messages slow her down, and she wants a coding agent's instructions to address both habits.

The sample `backend-conventions` skill in the GitHub repository anthropics/terraform-provider-anthropic ends with two lines on this. The skill is a `SKILL.md` instruction file in the `coding-agent` example for Claude Managed Agents:

```markdown
- Commits follow Conventional Commits; one logical change per PR.
See CHECKLIST.md before opening a pull request.
```

The first line tells the agent that commits follow Conventional Commits and that each pull request (PR) holds one logical change. The second directs the agent to another file, `CHECKLIST.md`, and fixes the moment for reading it: before a pull request is opened. Amara can use the same two-part pattern, with short rules in the skill and a pointer to a checklist.